**My loop finds the tool result block but no ID on it**

*I filter `response.content` for `bash_code_execution_tool_result` and get a match after my Agent Skill runs, yet I can't find `file_id` there. What am I missing? Python SDK.*

You've reached the first of three levels. That block's `.content` is an object to check for type `bash_code_execution_result`. Its own `.content` is a list of `bash_code_execution_output` blocks, and each of those carries a `file_id` for a file the Skill generated:

```python
file_ids = []
for item in response.content:
    if item.type == "bash_code_execution_tool_result":
        content_item = item.content
        if content_item.type == "bash_code_execution_result":
            for file in content_item.content:
                file_ids.append(file.file_id)
```

Here `response` is the Claude Messages API response. Pass the collected IDs to the Files API, which is how Skill-created documents are downloaded.